The `AnthropicGoogleCloud` client, currently in beta, does two jobs for code that calls Claude Models on Google Cloud (Anthropic managed), the Claude API run by Anthropic and reached through a Google Cloud project. First, it resolves your Google credentials. Second, it constructs the base URL out of three values: your project, the location and your workspace ID. That name is used in the Python and TypeScript SDKs, while the other SDK languages name the client differently.